Level 2 in the command-development skill's testing guide (testing-strategies.md, in Anthropic's plugin-dev plugin) is frontmatter field validation. Frontmatter is the YAML block at the top of a Claude Code slash command file, holding fields such as `model`, `allowed-tools` and `description`. This level tests three things: that field types are correct, that values fall in valid ranges, and that required fields, if there are any, are present.